**Q: My Claude Cowork on-call handoffs are decent already. Any small prompt tweaks that make them more useful?**

Two one-line additions improve the draft. To surface noisy alerts, add this to your Claude Cowork prompt:

```
list any alert that fired more than 3 times so we can tune it
```

With that line, the handoff doubles as your alert-hygiene backlog, a list of the alerts that need tuning. To help whoever inherits unresolved items, add:

```
for anything still open, link the relevant runbook
```

The next on-call engineer then has the fix one click away. Your runbook index belongs in Cowork's working folder, alongside the handoff template and last week's brief.